Tomasz maintains a .NET tool that sends long meeting transcripts to Claude through Vertex AI. To guess how big each request is before sending it, he divides the character count by a number he picked by trial and error. The guess is often off, especially for transcripts that mix Polish and English.

What he needs is token counting, which reports the size of an input in tokens, the units of text that a model processes. In the Anthropic C# SDK, version 1.1.0 of the Anthropic.Vertex package, released on 2026-12-18, added support for token counting on the Vertex AI client. If his project references an earlier release of Anthropic.Vertex, such as 1.0.6, Tomasz should update to 1.1.0 and replace his character-based estimate with a count obtained through the Vertex AI client.